A solo founder has written the separate files of her Zoom integration and now needs an entry point that starts everything and protects the right paths. The `index.js` file in the Zoom plugin's Server-to-Server OAuth with Redis example, in Anthropic's knowledge-work-plugins repository, shows the wiring.

It begins with `require('dotenv').config()` to load environment variables, calls `redis.connect()` at startup, and adds `express.json()` as a global middleware. It then mounts `tokenCheck`, the middleware that supplies the Zoom access token, in front of two routers:

```javascript
app.use('/api/users', tokenCheck, require('./routes/api/users'));
app.use('/api/meetings', tokenCheck, require('./routes/api/meetings'));
```

Because `tokenCheck` is listed before each router, it runs before any handler under `/api/users` or `/api/meetings`. The port comes from `const PORT = process.env.PORT || 8080;`, so the server listens on 8080 unless she sets `PORT`.